New comics arrive weekly, and a shop owner lets an agent write staff-pick blurbs each Tuesday night. She wants every night's work limited to five dollars.

A scheduled deployment in Claude Managed Agents (beta header `managed-agents-2026-04-01`) accepts the same `budget` object as a session: `{type: "limit", max_list_cost: {amount, currency}}`. The `amount` is a string in cents, so `"500"` is $5, and `USD` is the only currency. In the Python SDK:

```python
deployment = client.beta.deployments.create(
    name="Staff picks",
    agent=agent.id,
    environment_id=environment.id,
    async_tools={"type": "enabled"},
    initial_events=[
        {
            "type": "user.message",
            "content": [{"type": "text", "text": "Write this week's staff picks."}],
        },
    ],
    schedule={
        "type": "cron",
        "expression": "0 21 * * 2",
        "timezone": "America/New_York",
    },
    budget={
        "type": "limit",
        "max_list_cost": {"amount": "500", "currency": "USD"},
    },
)
```

The cap is copied onto each session at fire time, so every Tuesday's session gets its own $5 limit. From then on it behaves exactly like any other budgeted session.